**Cost of hedged requests**

Hedged requests, where a second attempt begins at a deadline and the first to finish is kept, add cost to a Claude API workload. Every task that reaches the deadline pays for a second attempt, though the charge is smaller if the slower attempt is cancelled. The total extra cost therefore rises with the share of tasks that get as far as the deadline.